**Q: Which setting makes Claude ask before every Drive change? I can't find it on my phone.**

Look for **Permission mode** and choose **Manual**. The option can also be labeled **Manually approve**, and it's the same choice. In Claude for iOS and Android, select **+** to reach the setting. Make the selection before you ask Claude to change anything through the Google Drive connector, such as creating a file, since new conversations can start in **Auto**, where Claude can make changes without asking. Not every message box has **Permission mode**. If yours shows **Chat** and **Cowork**, a conversation begun in **Chat** doesn't include it, and the connector's **Tool permissions** apply there. On Team and Enterprise plans, an Owner or Primary Owner can limit these choices.